**Can any Claude Platform organization turn on the transparency log as a standalone feature?**

*We pull the Activity Feed already, and I assumed the log was a separate product with its own signup and key.*

It isn't separate. The transparency log, currently in beta, is a part of Access Transparency, and Access Transparency is available to eligible customers. Once Access Transparency is enabled for your organization, Anthropic maintains one log for you; the log itself comes into existence when the first Access Transparency event is recorded after enablement. You read it through the Compliance API, using the key and scope that already work for the Activity Feed: a Compliance Access Key with the `read:compliance_activities` scope. Your existing feed credential therefore covers the log too.